**Pasting deleted text in Claude Code**

Getting deleted text back by pasting it became a keyboard action in Claude Code on November 21, 2025. The shortcut shipped in version 2.0.49 and follows the style of readline, so people familiar with readline keys will recognize it. The combination that pastes the deleted text is ctrl-y.